`org_claude_code_managed_settings_profile_deleted` is an activity type in the Claude Compliance API (`GET /v1/compliance/activities`) that records the deletion of a Claude Code managed-settings profile. `profile_id` holds the deleted profile's tagged ID (`cmsp_...`). Two numeric fields describe versions: `previous_version` is the profile's last live version number before the deletion, and `current_version` is the version number the deletion recorded.